After a trade show, the maker of a wedding-planning agent has two piles to clear: forty throwaway demo accounts from the booth, and a dozen real couples whose events are over. She never wants to see the demo accounts again, but she likes being able to look up which couples had connected what.

Each account has a vault in Claude Managed Agents (beta, header `managed-agents-2026-04-01`), meaning a collection of one end user's third-party credentials. There are two ways to retire a vault or a credential.

Archive suits the couples. It purges the secrets and retains the records, which gives her an audit trail:

```
POST /v1/vaults/{id}/archive
```

Delete suits the demo accounts. It is a hard delete, and the record is not retained, so nothing is left to look up afterwards.